A host allowlist, a metacharacter blocklist and quoting/`--` discipline are the safety predicates shared by the plugin marketplace CI actions in anthropics/claude-plugins-community, a GitHub repository that its README marks as deprecated. The three composite actions, `validate-plugins`, `bump-plugin-shas` and `scan-plugins`, are each bot-free, and each one takes these predicates from the same file: `validate-plugins/lib/common.sh`.